A 400 error on a Claude Messages API request that sets `thinking.display` to `"titles"` can mean the beta header is missing, since the API rejects that display value without it. The header is `thinking-display-titles-2026-12-01`, and it belongs on every such request, not only the first one. Together with streaming and the `"titles"` value, it turns on thinking titles, a beta feature that sends short lines saying what Claude is working on as it reasons.